**Runbook: removing a user from an app that uses Sign in with Claude**

Use this when an account must lose access and must not come back. Sign in with Claude is a Beta Service, so its behavior can change. The job has two parts, because ending the sign-in connection (the lasting link between the app and the user's Claude account) does not stop a new sign-in.

**1. Block the `sub` in the app.** The `sub` comes from the user's ID token claims. Unlinking leaves it unchanged and does not block the user, so refusing later sign-ins is the app's responsibility.

**2. Revoke the link.** POST this body to `https://auth.claude.com/v1/oauth/revoke`, using the newest refresh token stored for the user. The last two fields are the client authentication for an app that uses a client assertion.

```json
{
  "token": "<newest refresh token>",
  "client_id": "clid_01ABcDeFgHiJkLmNoPqRsTuV",
  "client_assertion_type": "urn:ietf:params:oauth:client-assertion-type:jwt-bearer",
  "client_assertion": "<client assertion>"
}
```

If the call fails, record the HTTP status and the `error` code, and keep the rest of the response body out of logs.

**3. Alternatively, unlink in the Claude Console.** With the Admin role, open the app from the OAuth apps page. Locate the user's `sub` on **User events** and copy the most recent **Connection ID**. Switch to **Overview**, find the row with that ID, choose **Unlink** from the row's menu, and confirm. If the ID can't be found, the remaining route is for the user to unlink on claude.ai.

**4. Allow for tokens that outlast the unlink.** Whichever route ended the connection:

- The refresh token stops working at once.
- The access token stops working within a few minutes.
- The ID token is valid until its expiry, 10 minutes after issue.

An unlink can't be undone, so confirm the account before step 2 or 3.